After building an NDA playbook project in Claude, a senior counsel named Hana is ready to bring in six colleagues. Her first instinct is to give everyone full rights and to drop incoming drafts into the project's files so they're easy to find.

Both habits are worth changing. A project holds files and instructions that its chats use, and on Claude Team and Enterprise plans it can be shared so that all reviewers work from the same files. Hana should reserve **Can edit** for the people who maintain the playbook, since editors can also change who has access.

Anyone the project is shared with can open its files. For that reason, counterparty drafts stay out of the project files, and each reviewer attaches a draft to the individual chat where it's being reviewed.